For looking at portfolios and account details held at Scalable Capital, Claude has several named tools to draw on. On the portfolio side these are `list_accessible_portfolios`, `get_portfolio_overview`, `get_portfolio_holdings` and `get_portfolio_cash_breakdown`. On the wider account side they are `get_account_profile`, `get_wealth_overview` and `get_transaction_details`. All seven appear in the tool list of the Scalable Capital plugin, which is published in the Claude marketplace on claude.com.